**Showing captions in a Zoom Video SDK web app**

Captions reach a Zoom Video SDK for Web app through the `caption-message` event as a `LiveTranscriptionMessage`. Whether captions are enabled or disabled comes through `caption-enable` as a `boolean`, and caption status through `caption-status`. Transcription itself begins with `startLiveTranscription()` and ends with `stopLiveTranscription()`, while `enableReceivingCaption(enable)` switches captions on or off and `setSpokenLanguage(language)` sets the spoken language. The partner-built Zoom plugin's web reference places these methods on `LiveTranscriptionClient`.

```typescript
const client = ZoomVideo.createClient();
client.on('caption-message', (message) => { /* LiveTranscriptionMessage */ });
client.on('caption-status', (status) => { /* {autoCaption, lang?, ...} */ });
client.on('caption-enable', (enabled) => { /* boolean */ });
```